A hardware store's ordering assistant has a demo mode for trade shows, where visitors may chat but nothing should be ordered or emailed. The developer added "do not use any functions" to the prompt and wants a firmer switch.

The Claude Messages API has one: set the `tool_choice` type to `none`, and Claude can't call tools. It is one of four options:

* `none`: no tool calls.
* `auto`: a call is optional, and Claude decides.
* `any`: a call is required, and Claude picks the tool.
* `tool`: a call to the one tool you name is required.

Live mode can use `auto`, the default when tools are provided. The forcing options `any` and `tool` return a 400 error on Claude Fable 5.2 and 5.1, Claude Mythos 5.2 and 5.1, Claude Opus 5.6 and 5.5, and Claude Sonnet 5.6 and 5.5. With prompt caching, switching options invalidates cached messages.